Simply skipping a field is different from sending it empty, as the platform team at a bike-share company found. Their Go, Java, Rust and Ruby services left the speed off each backup entry, and retries kept asking for the quick tier.

These services use client-side fallback, where Claude SDK middleware retries a refused request on another model. For a fast mode request, an entry without `speed` retries at `"fast"`, while an explicit null gives standard speed. Each SDK writes the null its own way:

| SDK | Null `speed` on a fallback entry |
| --- | --- |
| Go | `ExtraFields: map[string]any{"speed": nil}` |
| Java | `.speed(Optional.empty())` |
| Rust | `Nullable::Null` |
| Ruby | `{model: model, speed: nil}` |

The same forms send null in server-side fallback. There it means standard speed only with the `server-side-fallback-2026-07-01` beta. With `server-side-fallback-2026-06-01`, it counts as not set.